**Does Claude get my Copilot Money password when I connect the two?**

It doesn't, according to Copilot Money. Sign-in to the Copilot Money connector uses OAuth, which Copilot Money calls "the same secure login standard used by our data aggregators," and the company says this means your Copilot credentials are never shared with the AI tool. Keeping credentials private is separate from how your financial data is handled once it is connected, and for that Copilot Money recommends reviewing the AI tool's privacy policy before connecting, so that you understand how your data may be used.